**The `org:admin` scope and the role it requires**

`org:admin` is the scope on an access token that authenticates requests to the Admin API; the token goes in the `authorization: Bearer` header. In a Claude Console organization, a user can sign in with this scope only while holding the admin organization role. Some Admin API endpoints accept no other credential: the ones for service accounts, federation issuers and federation rules take only an `org:admin` access token.